**Reference card: three ways to get a current `ant` binary**

An access token with the `org:admin` scope lets a person manage a whole Claude Console organization, and the sign-in that issues it needs the latest version of the `ant` CLI. An existing installation is therefore worth checking first. Print the installed version:

```bash
ant --version
```

Compare that output with the newest release listed at github.com/anthropics/anthropic-cli/releases. If yours is older, install the latest version by one of these methods.

| Method | Where it applies | Prerequisite or follow-up |
| --- | --- | --- |
| curl script | macOS, Linux, Windows Subsystem for Linux (WSL) | Run as shown below |
| Homebrew | macOS | Uses the formula `anthropics/tap/ant` |
| `go install` | Installing from source | Go 1.26.11 or later; `PATH` may need an addition |

The curl script is one line:

```bash
curl -fsSL https://platform.claude.com/install/ant.sh | sh
```

Mac users with Homebrew can run this instead:

```bash
brew install anthropics/tap/ant
```

A source install has two parts. The first command builds the CLI and puts the binary in `$(go env GOPATH)/bin`. The second adds that directory to `PATH` and is needed only if the directory isn't already there:

```bash
go install github.com/anthropics/anthropic-cli/v2/cmd/ant@latest
export PATH="$PATH:$(go env GOPATH)/bin"
```

The module path includes `/v2/` and ends in `cmd/ant@latest`. A machine whose Go toolchain is older than 1.26.11 doesn't meet the requirement for this method, so update Go, use curl on macOS, Linux or WSL, or use Homebrew on macOS.